Automatic mirroring of Claude Agent SDK for Python messages into an S3 bucket needs a store object set on `ClaudeAgentOptions(session_store=...)`. The SDK does not install the AWS client `boto3`, so add it:

```bash
pip install claude-agent-sdk boto3
```

Next, copy the reference adapter into your project (it is example code, not maintained for production) and give it a bucket, a prefix and a client. Inside an async function, with `boto3`, `query`, `ClaudeAgentOptions` and your copy imported:

```python
store = S3SessionStore(
    bucket="my-claude-sessions",
    prefix="transcripts",
    client=boto3.client("s3", region_name="us-east-1"),
)

async for message in query(
    prompt="Hello!",
    options=ClaudeAgentOptions(session_store=store),
):
    ...
```

The class doing the writing is `S3SessionStore`.